**Q: Someone on my team mentioned a "turn-scoped system message." I only know the normal system prompt. What is it and how do I write one?**

In the Claude API, a turn-scoped system message is an entry inside the `messages` array whose role is `"system"` and which carries `clear_at: "next_user_message"`. The API clears it once a later user message exists. Here is one holding a tool-call batching reminder for Claude Fable 5.1:

```python
messages.append(
    {
        "role": "system",
        "content": "First privately list what you need next; then request every item "
        "that doesn't depend on another's result in this one response.",
        "clear_at": "next_user_message",
    }
)
```

The feature is in beta, so the request needs the beta header `mid-conversation-system-clear-at-2026-08-21`. In the Python SDK, pass that string in the `betas` list of `client.beta.messages.create`.